Leaving a legal team its time for "the decisions that need a lawyer" is the goal Anthropic gives for bringing Claude into legal work. The division of labour it describes has Claude take the initial pass over contracts, regulatory change, and renewals. This is how Anthropic sums up its Claude for legal teams offering.